**Q: I'm comparing Anthropic's enterprise controls for Claude. I assumed audit logs and retention settings come with any offering. Do they, and what else is on the list?**

They don't: Anthropic's Claude enterprise solutions page says data retention controls and audit logs are currently available on Claude Enterprise only. The full list of security, compliance and admin controls on that page is:

- Single sign-on (SSO/SAML) and domain capture
- SOC 2, ISO 27001, GDPR and CCPA compliance
- Usage analytics and reporting
- Directory sync (SCIM)
- Spend controls
- Data retention controls
- Compliance API
- HIPAA-ready offering
- Audit logs and OpenTelemetry monitoring
- Role-based access control

The Compliance API gives programmatic access to activity logs, chats, files and projects.